One approval pattern carries over unchanged between Python, TypeScript, Java, Go, Ruby, PHP and C# agents on the Claude API: let the tool itself refuse. A `send_email` tool, for instance, asks for confirmation before sending and answers "user declined" when it gets a no, so nothing is sent. Because the check sits inside the tool's run function, it holds on the beta SDK tool runner whichever language you use. Writing a manual agentic loop, in which you make the API calls and execute tools yourself, is still the preferred route to human-in-the-loop approval.